Which terms govern an app that bills Claude API usage to its customers' organizations? The developer's agreement with Anthropic applies, the Commercial Terms of Service being one example, along with the Service Specific Terms. The software is prerelease, so production use might not be suitable, and changes to endpoints, parameters, or behavior are possible while the beta lasts. These conditions come with the Beta Service status of Claude Platform OAuth, the service that includes Linked billing.